Context space does not free up at the moment a summary is requested; it frees up only at the swap. Any turns exchanged in between pile onto the complete history, which is why the request must go out before the window is nearly full. While it runs, the summary call sits open next to the conversation's own request, making two at once, and it consumes rate limits like an ordinary call. Both constraints belong to background compaction, in beta on the Claude API.